**The `if content:` check in `add_response` (Python, Claude async tools)**

`if content:` is the check that keeps an empty response out of `messages` in Anthropic's Python example of an async tool loop on the Claude Messages API.

```python
def add_response(content: list[ContentBlock]) -> None:
    if content:
        messages.append({"role": "assistant", "content": content})
        last_results.clear()
```

With empty content, nothing is appended and the loop continues. The previous `user` message of tool results stays last, so the next results merge into it. That merge also happens when the loop stops before storing a response, after an error or a response that stopped early, and the program then ends the calls that are still running in the background.